**Q: Before I write any code: who's allowed to manage Claude Tag Bundle plugins over the API, and what has to be in place?**

Access is limited to Claude Enterprise organizations. The Claude Tag API is in beta, under the beta header `experimental-claude-tag-2026-10-21`.

To manage the plugins that a Bundle loads into Claude's Slack sessions, line up three things:

* The general Claude Tag API prerequisites.
* An Enterprise Admin API key, stored in the `ANTHROPIC_API_KEY` environment variable. It needs `read:claude_tag` to read a Bundle's plugins, `write:claude_tag` to change them, and `read:plugins` to find your organization's plugin IDs.
* The ID of the Bundle you want to manage, which starts with `capp_`.